`kling-3-standard` and `kling-o1-edit` are two siblings of Kling 3 Pro listed in the QuickDesign skill for @quickdesign/cli. The skill describes `kling-3-standard` as cheaper and suited to simpler animation, meant for loops where the quality bump of Kling 3 Pro isn't worth it. It describes `kling-o1-edit` as an edit operation for niche use, with a fixed cost of 64cr.